Signing in to other apps with Claude, the feature that lets a person use a Claude account to sign in to another app, is in beta and carries a limit on Claude Enterprise plans. Users on an Enterprise plan can't sign up for an app while they connect it to Claude.